Secure scanning in Rubrik Code Guardian runs each review from an air-gapped copy of the customer's code. The review takes place in an isolated environment, and that environment is removed when the run ends. According to the product's Claude Marketplace listing, this arrangement means the customer's live repositories stay untouched while the Claude-powered service examines the code.